`ant` and cURL can both build a Claude Managed Agents (beta) request that contains the `multiagent_20261001` block for dynamic workflows. They apply in two situations: the SDK won't be upgraded, or no SDK release has the dynamic workflow types yet. The block's value is:

```json
{"type": "multiagent_20261001", "workflows": {"type": "enabled"}}
```

Leave a note to upgrade later. Don't cast the block or the `workflow_run.*` events, and don't silence the type checker, to push them through an older SDK.